A florist network's developer was about to type a secret into the Compose file so that the TLS files could be generated for a link between Claude Enterprise and a delivery-route MCP server. The MCP tunnel's "Setup token" option takes the token at a prompt. An Owner creates the token, and the setup component uses it with the tunnel certificate API, which is in beta.

From the Docker Compose deployment directory, in bash or zsh, run this and paste the token:

```bash
(
  printf 'Setup token: '; read -rs API_TOKEN; echo
  export API_TOKEN
  docker compose run --rm -T -e API_TOKEN setup </dev/null
)
```

Setup writes its certificate authority (CA) and the proxy's server certificate to `data/`, and it keeps a CA that it finds there. Revoke the token as soon as setup passes: until it's revoked or expires, its holder can add or revoke a CA on the tunnel.